**AWS profiles and WSL Code sessions**

An AWS profile is one of four ways Claude Desktop can authenticate to Claude Platform on AWS, and it uses a named profile on each device. It does not work for Code sessions in Windows Subsystem for Linux (WSL): with an AWS profile, Claude Desktop refuses those sessions. A deployment in that position should use an API key or a helper script, a script on each device that prints the key.